**The Secret has a new key: what is left to do?**

Storing a fresh environment key doesn't finish the renewal in a Kubernetes install of self-hosted Claude Managed Agents. After the server chart's `helm upgrade` has put the key in place, the dispatcher still has to read it, and a restart makes that happen. Renewing the dispatcher's certificate ends the same way. In both cases the target is the deployment `cma-dispatcher` in the namespace `cma`:

```bash
kubectl -n cma rollout restart deployment/cma-dispatcher
```